Queueing is built into Claude Managed Agents sessions. A client may send one event after another while the session is `running` or `idle`, and the session works through them in the order they were sent, so no reply has to arrive between messages. Two situations switch queueing off. A session at `stop_reason: requires_action` is waiting on the client, and a session paused at `budget_reached` has hit its budget. Both accept only settle events. In the first case a `user.message` returns a 400 unless the session has async tools; in the second, changing or removing the budget resumes the session.